**What a Cowork briefing looks like**

A daily briefing made in Cowork, the Claude workspace that queries connected tools, is structured and organized by priority. Where relevant, context from different platforms is synthesized into a single item. One entry might report that pipeline velocity is down 15% this week and point to a #sales thread about two deals slipping to next quarter. Another might note a Slack mention about a vendor contract renewal and link it to a Notion task due Friday.